**The technology history behind retail doubts about AI**

Inventory systems that showed phantom availability, marketing automation that produced off-brand content, personalization engines whose recommendations were irrelevant, "omnichannel" systems that caused more integration problems than they solved, and e-commerce platform migrations that disrupted peak-season sales are all part of what retail professionals have lived through. "This history creates legitimate skepticism," Anthropic writes in its Enterprise AI Transformation Guide for Retail, which advises retailers to address that skepticism directly.